# Walkthrough: a custom traces path and a span size cap in the Claude API

Suppose a collector accepts OpenTelemetry traces at `/collect/traces` and its operators want exported spans kept small. Both needs are handled in the `traces` object of a Claude API telemetry destination, created with the beta endpoint `POST /v1/organizations/telemetry_destinations`.

```json
{
  "endpoint_url": "https://gateway.example.com",
  "workspaces": { "type": "all" },
  "traces": {
    "enabled": true,
    "endpoint_url": "https://gateway.example.com/collect/traces",
    "max_content_bytes": 2048
  }
}
```

The inner `endpoint_url` is a complete URL. The API posts traces there verbatim and does not append `/v1/traces`. Any path is accepted, but the scheme, host and port have to equal those of the outer `endpoint_url`, and the outer URL's other rules apply, including the limit of 2,048 characters.

`max_content_bytes` asks that one exported span hold no more than 2,048 bytes of content, meaning model prompts and responses and tool inputs and outputs. The field takes values from 1 to the API's maximum, and the error for a larger value names that maximum. Leaving the field out on create, or passing `null`, means only the API's maximum applies.

This body omits `content_mode`, so the destination gets the default, `metadata_only`. The cap is kept and begins to apply once `content_mode` is `content`. The `"enabled": true` line repeats the default and could be dropped, though it could not be replaced by `null`.

To confirm that the custom path works, check `delivery_health.traces` on the `BetaTelemetryDestination` object, which shows the latest results of span deliveries.